A developer at a small logistics firm has been asked to prototype an AI feature by the end of the week and does not want to begin from an empty folder. She is looking for working projects that she can read, run and reshape.

Claude Quickstarts, kept in the GitHub repository anthropics/claude-quickstarts, addresses that need. It is a collection of projects meant to get developers started quickly on applications that use the Claude API. Each quickstart is designed as a foundation, so she can pick the one closest to her goal, such as the Customer Support Agent or the Financial Data Analyst, then build on it and customize it for her own requirements.